Custom visuals in Claude are built with HTML, the same building blocks used for web pages. They aren't photos or illustrations. Because Claude constructs them this way, the diagrams and charts that appear inline in its responses are interactive and specific to the user's question rather than static images. The feature is in beta for all Claude users on web and desktop, in chat and Cowork.